**Ops engineer here. An unattended Claude Fable 5.1 agent might see a familiar error and restart a service on reflex. Does the recommended autonomy prompt address that?**

Yes. Anthropic's autonomy system prompt block, which has Claude Fable 5.1 keep working without asking permission for requested steps, closes with a safeguard for state-changing commands:

```text
Before running a command that changes system state (such as restarts, deletes, or config edits), check that the evidence actually supports that specific action. A signal that pattern-matches to a known failure may have a different cause.
```

The reasoning is that a symptom can resemble a well-known failure while coming from somewhere else. Under this instruction, recognizing an error message isn't enough to justify a restart, a delete, or a config edit. The model is told to confirm first that what it has observed supports that particular command.